**Moving a quilt shop's know-how out of one giant prompt**

A quilting supplier's developer pastes cutting instructions into an agent's prompt and has nowhere to put the swatch photo that goes with them.

The Anthropic Terraform provider's `anthropic_skill` resource publishes a folder of files as a skill, which an agent lists in its `skills` argument. Each `file` block sets `path`, the file's location in the skill, and exactly one of `source` (a file on disk, binary files included) or `content` (text in the configuration). These blocks go inside the resource:

```hcl
file {
  path   = "cutting-guide/SKILL.md"
  source = "files/SKILL.md"
}
file {
  path   = "cutting-guide/swatch.jpg"
  source = "files/swatch.jpg"
}
file {
  path    = "cutting-guide/seams.md"
  content = "Allow a quarter inch."
}
```

Every `path` starts with the same top-level folder, with `SKILL.md` directly inside it. The `name` in the `SKILL.md` frontmatter must match that folder, so here it is `cutting-guide`.